Ingrid runs the tooling for a documentation team. She wants an activity feed that says whether Claude opened a file, wrote one, swapped some text or hit a problem, and she has been guessing from Claude's own commentary.

The Claude Messages API labels each outcome directly. For the `text_editor_code_execution` server tool, the response includes a `text_editor_code_execution_tool_result` block with a `tool_use_id` and a `content` of one of four types: `text_editor_code_execution_tool_result_error`, `text_editor_code_execution_view_result`, `text_editor_code_execution_create_result`, or `text_editor_code_execution_str_replace_result`. Each type has different fields, so the feed should read `type` before anything else.

In Python, with `block` as one parsed content block:

```python
LABELS = {
    "text_editor_code_execution_tool_result_error": "Failed",
    "text_editor_code_execution_view_result": "Viewed",
    "text_editor_code_execution_create_result": "Wrote",
    "text_editor_code_execution_str_replace_result": "Replaced text",
}
if block["type"] == "text_editor_code_execution_tool_result":
    print(LABELS[block["content"]["type"]])
```